The help desk at a property-insurance broker wants a runbook for callers who say Claude shows **Your current network can’t access this organization**. That page comes from IP allowlisting, a beta feature, and recovery has four steps to try in order:

1. Connect to a listed office network or VPN and click **Try again**. Reload the page if that button is absent.
2. Have an admin or owner on a listed network add the caller's address.
3. If the caller is an admin or owner and the checkbox allowing access to the settings page "from any IP address" is selected, they can fix the list themselves.
4. If no admin or owner can reach the page, ask Anthropic support (support.claude.com) to turn off the allowlist.

In a Claude Enterprise organization, admins can't change the list, so "admin or owner" means an owner or primary owner.